Getting both a ranking and an accurate total out of QuickBooks aging data takes two separate calls. Names and their order come from a constrained call, one limited with a parameter such as `top_n`, which can identify the biggest offenders but cannot give the total. The total comes from the A/R or A/P line on the balance sheet, because that line always covers the whole book and is always small. This two-call rule belongs to `quickbooks-report-traps.md` in Anthropic's Small Business plugin.